Whatever Anthropic writes through the review role of a customer-held S3 bucket under Claude Platform's Enterprise Frontier Safeguards (EFS) has to request `aws:kms` server-side encryption and name the CloudFormation stack's KMS key. The prefixes differ on `If-None-Match`, which makes S3 refuse a write onto a taken name. Writes to `review-cases/` do not need it, and they are granted by the statement `ReviewWritesCasesNamingTheKey`. Writes to `review-summaries/` and `review-notices/` do need it, under the statement `ReviewCreatesSummariesAndNotices`.